**Q: I'd love to see for myself how much difference programmatic tool calling makes. Is there a quick before-and-after in Anthropic's Building blocks workshop?**

The program `02_programmatic_tools.py` in `anthropics/cwc-workshops` provides one. Programmatic tool calling lets Claude call your tool from sandbox code, and in this demo Claude writes one piece of Python that calls the sample tool `vehicle_route_get` forty times. Only what the script prints goes back to the model.

```bash
python 02_programmatic_tools.py
```

Note the tool-call and request counts on the last line. Then change one line and run it again:

```python
FROM_CODE = False
```

The answer is the same, but now all forty results land in the context. Compare the last line of the two runs.